`disableDesktopLocalSessions`, which turns off on-device Code sessions in Claude Desktop v1.37937.0 or later, takes the JSON Boolean `true` in `managed-settings.json`:

```json
{
  "disableDesktopLocalSessions": true
}
```

If you deliver server-managed settings, set the key there and on each computer. A `false` in one of those places keeps local sessions available, but `true` in the other can turn them off. Without server-managed settings, the desktop app reads the key from one managed source by default.